**Q: Writing error handling for Get Cost By Dimension. Any endpoint-specific error codes, and where do I read them?**

The beta Get Cost By Dimension endpoint in the Claude API (`GET /v1/organizations/analytics/cost`) lists one specific error code, `cmek_key_disabled`, which comes with HTTP status 400. You find the code in the response body, as the value of `error.details.error_code`. Check that field instead of relying on the status alone, because a 400 has other causes on this endpoint: requests from organizations with HIPAA readiness enabled also return 400, since the endpoint is not available to them. Beyond that code, the endpoint can return the Claude API's general HTTP errors, as any method can, and an expired pagination cursor returns HTTP 410.